**Three steps for summarizing a stack of linked agreements with Claude**

*A master lease, its amendments and several subleases need one combined summary, but together they're more text than Claude can take in a single request. How do people handle that?*

Use meta-summarization, a chunking method built for this case. Legal work often involves one long document, or many related documents at once, that surpass Claude's context window, the amount of text a request can hold. The method has three steps:

1. Break the text into smaller, manageable chunks.
2. Have Claude summarize each chunk separately.
3. Give Claude those chunk summaries and ask it to merge them into one summary of the whole.

The result of step three is the meta-summary. Claude reads the source text only one chunk at a time, and the last request works from the summaries.